After clicking through settings for half an hour, the developer of a warehouse-inventory assistant on the Claude API still hasn't found how to start logging views of his organization's prompts by Anthropic staff across every workspace.

The feature is Access Transparency, and organization-wide enablement starts with a request:

1. The customer contacts its Anthropic account representative.
2. Anthropic confirms that the organization meets the eligibility criteria and enables the capability at the organization level, covering all workspaces.
3. `anthropic_access` activities then appear in the Compliance API Activity Feed under the existing Compliance Access Key.

He should first check whether his organization has Enterprise Frontier Safeguards or Enterprise Data Controls. Such organizations don't need to request Access Transparency. On Claude Platform, Claude Platform on AWS and Claude Models on Google Cloud (Anthropic managed), it turns on automatically for a workspace when certain steps are taken in that workspace.